One function does everything in a wedding-planning startup's seating-chart feature. Each time a couple clicks the button, it defines the agent, defines the sandbox, and starts the job. The developer notices a growing pile of identical agents.

Integration code for Claude Managed Agents belongs in two clearly separated parts. Setup defines the reusable resources: the agent config (tools, skills, model, system prompt), which is versioned, and the environment config, which describes the sandbox and can be shared across agents. These are written as files and synced with `ant apply`, and their IDs land in `claude-lock.json`.

Runtime code runs sessions, where a session is one run of the agent. The button handler holds only this part. The agent and environment IDs are copied once into the app's own config or environment variables, so the running app does not depend on the lockfile.